**Q: I'm new to managing Anthropic with Terraform and saw `anthropic_beta_organization_webhook` in the docs. What does it represent?**

It is a data source in the Anthropic Terraform provider, which is in public beta and is installed from the source address `anthropics/anthropic`. The data source represents a webhook endpoint: an HTTPS URL that receives a signed request for each event it subscribes to. The word "organization" in the name describes ownership. This endpoint belongs to your Anthropic organization as a whole rather than to one of its workspaces. Reading it requires an organization-level credential. Since the provider is beta pre-release software, Anthropic notes that there may be breaking changes that require updates to your configuration.